An IT administrator runs Claude Desktop for a firm whose sessions go through a third-party provider. He controls configuration centrally and wants to set the auto mode model variable there for those sessions.

Claude Code 2.1.323 added support for `CLAUDE_CODE_AUTO_MODE_MODEL` in managed settings for Claude Desktop sessions on third-party providers. The administrator puts `CLAUDE_CODE_AUTO_MODE_MODEL` in his organization's managed settings. One condition governs the timing: the setting takes effect once Claude Desktop includes version 2.1.323 of Claude Code. If he adds it and sees no change in Desktop sessions, the thing to check is whether the Claude Desktop build on his users' machines includes that version yet.